# Configuration review: custom role model settings in Claude Enterprise

An admin submitted this plan for the Models tab of two custom roles (Organization settings > Roles > select a role > Models tab).

- Organization: Claude Fable disabled, Claude Opus as the default model.
- Research role: Claude Fable granted and set as the role's default model.
- Support role: Claude Sonnet and Claude Haiku only, with a low effort cap on Sonnet and a default effort of Max.
- One analyst belongs to groups that hold both roles.

**Finding 1: the Research role can't grant Fable.** Giving research roles Fable as their default over an Opus organization default is a supported pattern. It fails here because a role grants only a subset of the models enabled for the organization. Disabling a model at that level removes it from every picker for everyone, Owners and Admins included. Enable Fable org-wide, then leave it out of roles that shouldn't have it.

**Finding 2: the Support role's default effort is invalid.** A role's default model can start new conversations at Anthropic's recommended effort or at a specific level, but never above the effort cap for that model.

**Finding 3: the analyst isn't held to the Support limits.** Model access is additive across roles, so the analyst gets every org-enabled model that either role grants. The highest effort cap among a member's roles also wins. For a bound that no role can exceed, set an effort cap for the whole organization.

**Scope.** Role-level access applies to members on Custom roles. Claude in Chrome and Claude Security don't support model access and effort restrictions yet.